A freelance developer named Yusuf is writing URL templates for a client's script that calls the Claude Compliance API. His template filler substitutes values by placeholder name, and two of his URLs come out with the placeholder still unfilled. He wonders whether he mistyped something.

The cause is that the Organizations endpoints use two different names for the path parameter that identifies the organization. The users, user_preferences and roles endpoints use `{org_uuid}`, while the settings and security_posture endpoints use `{organization_id}`:

```
GET /v1/compliance/organizations/{org_uuid}/users
GET /v1/compliance/organizations/{org_uuid}/user_preferences
GET /v1/compliance/organizations/{org_uuid}/roles
GET /v1/compliance/organizations/{organization_id}/settings
GET /v1/compliance/organizations/{organization_id}/security_posture
```

Yusuf had supplied a value only for `org_uuid`, so the last two templates stayed empty. Supplying a value for `organization_id` as well lets his filler complete the settings and security_posture URLs.